A bicycle shop's build configurator chats with customers through Claude Fable 5. One rider has settled on a steel frame and worked out her size. When she says "finish it off however makes sense," the reply recalculates the size, reopens steel versus aluminum, and describes wheels it then discards.

Claude Fable 5 can overplan on ambiguous tasks, and this prompt rules out exactly those three habits:

```text
When you have enough information to act, act. Do not re-derive facts already established in the conversation, re-litigate a decision the user has already made, or narrate options you will not pursue in user-facing messages. If you are weighing a choice, give a recommendation, not an exhaustive survey. This does not apply to thinking blocks.
```

The size is the established fact, the frame is the settled decision, and the wheels are the unpursued option. Thinking blocks are explicitly exempt.